The `github_repository` resource mounts a GitHub repository on a Claude Managed Agents session, and it also brings in skills stored in that codebase. At session start the platform scans the `.claude/skills` directory at the repository root, and every skill it finds becomes available to the agent. Skills are reusable, filesystem-based packages of domain expertise. This route exists for cloud sandboxes only: self-hosted sandboxes don't support `github_repository` resources, so they cannot load repository skills.